# Code review: `sidebar` as an MCP App display mode

**The change.** A dashboard built with the MCP Apps SDK should open in Claude's side panel, next to the conversation. The server sets `preferredDisplayMode` to `fullscreen` on the view's `ui://` resource. The view's script passes this object as the second argument of the `App` constructor:

```js
{ availableDisplayModes: ["inline", "sidebar"] }
```

An "Open in panel" button also passes `sidebar` to `requestDisplayMode`.

**Blocking: the view won't start.** The SDK defines three display mode values, `inline`, `fullscreen`, and `pip`, and `sidebar` isn't among them. With an undefined value in `availableDisplayModes`, `ui/initialize` fails with an invalid params error, `app.connect()` rejects, and the dashboard never starts.

**Blocking: the button has the same defect.** Once the constructor is fixed, the button's `requestDisplayMode` call would still reject with an invalid params error. That outcome differs from a refusal, where the call resolves with the view's existing mode. The button should request `fullscreen`, the value that Claude reports both for the side panel and for full screen.

**Deleting the bad entry isn't enough.** This version starts, but it defeats the purpose of the change:

```js
{ availableDisplayModes: ["inline"] }
```

Without `fullscreen` in the list, the view doesn't support that mode, so it stays in the conversation whatever `preferredDisplayMode` says.

**Requested version:**

```js
{ availableDisplayModes: ["inline", "fullscreen"] }
```

Also show the button only when `fullscreen` is in `hostContext.availableDisplayModes`, the list of modes that Claude offers to the view. Claude puts `inline` and `fullscreen` in that list, or only `inline` where views can't leave the conversation.